Consider a Model Context Protocol (MCP) tool that spins up a VM and needs the user's interaction to manipulate it, or one that accesses an agent. State accumulates on the server in these cases: a lot may be generated before the server asks the client for more information and must be resumed once the answer comes, or background processing may continue during the wait and need tracking. The Multi Round-Trip Requests proposal, SEP-2322 of 2026-02-03, labels such tools persistent, in contrast to ephemeral tools that keep no server-side state.